**Retiring the laptop that stays on overnight**

Tomás maintains an open-source library alone. He leaves an old laptop running in a closet so that a homemade script can start Claude Code while he sleeps, and the job silently fails whenever the machine shuts off.

A Claude Code cloud scheduled task, formerly called a routine, replaces that setup. It bundles three things: a prompt, the repository it works on, and any connectors it needs. Whenever it is triggered, the bundle runs in the cloud on Anthropic's infrastructure. Tomás writes no script, runs no server, keeps no machine on overnight and maintains no workflow file. He describes the job once, at claude.ai/code/routines or with `/schedule` inside Claude Code.

Cloud scheduled tasks are a research preview, so their behavior and limits may change, which he should weigh before relying on one for anything important.